**Q: What goes in the URL when fetching a telemetry destination, the display name or the workspace?**

I assumed I could look it up in the Claude API by the friendly name we gave it.

**A:** Neither of those. The Claude API's Retrieve a Telemetry Destination endpoint identifies the destination by its ID, a string that starts with `tdst_`. That ID fills `destination_id`, the endpoint's only path parameter:

`GET /v1/organizations/telemetry_destinations/{destination_id}`

A telemetry destination is an OpenTelemetry export target owned by your organization. Its `display_name` and the `workspaces` that it covers come back in the response, but the value in the path has to be the `tdst_...` ID.